**Input versus output in the no-compaction baseline**

The no-compaction baseline in the Claude Cookbook compaction tutorial (November 24, 2025) was dominated by input tokens. While `claude-sonnet-4-6` processed 5 support tickets through the Anthropic Python SDK's beta tool runner, with the conversation history never summarized, each turn produced only 56 to 372 output tokens. Input per turn ranged from 1,537 to 9,475 tokens. Even the smallest input was several times larger than the biggest output, so input accounted for almost all of the usage.